Claude Fable 5.2 improved on Claude Fable 5.1 in both score and cost when each ran alone on Anthropic's internal defect-search benchmark. The advantage appeared at every effort level:

| Effort | Score gain | Cost reduction |
| --- | --- | --- |
| `low` | 3.6 points | 32% |
| `medium` | 3.8 points | 37% |
| `high` | 6.1 points | 21% |

The largest score gain came at `high`, and the largest saving came at `medium`.